**Moving a repository between write and read-only access in a Claude Tag Bundle**

Switching a GitHub repository from write access to read-only access in a Claude Tag Bundle, or the reverse, takes a request that contains both the write-access list and the read-only list. An omitted list stays as it was, while one sent as null or empty is wiped. Any entry that is new to a list has to be available to the organization. The beta organization API endpoint that replaces these lists is Update Bundle Repositories:

```
POST /v1/organizations/claude_tag/bundles/{bundle_id}/repositories
```